Two teams at a logistics company compare models for a shift-scheduling tool, sending identical bare requests to Claude Opus 5 and Claude Opus 5.5. They assume that matching code means matching reasoning depth.

It doesn't, because the defaults differ. In the Claude API, `output_config.effort` controls how deeply Claude Opus 5.6, Claude Sonnet 5.6 and Claude Opus 5.5 think. Its default on those three models is `medium`, while Claude Opus 5 defaults to `high`. The bare requests therefore ran at different effort levels.

Setting the value explicitly removes the mismatch. Thinking is always on for Opus 5.6, Sonnet 5.6 and Opus 5.5, so `thinking` can be left out. A Python SDK call at `high`, here on Claude Opus 5.6:

```python
response = client.messages.create(
    model="claude-opus-5-6",
    max_tokens=16000,
    output_config={"effort": "high"},
    messages=[{"role": "user", "content": "Build next week's forklift roster."}]
)
```